Suppose an IAM policy on Claude Platform on AWS denies `aws-external-anthropic:Delete*`, yet `DELETE /v1/skills/{id}/versions/{version}` is not blocked by it. Likewise, `POST /v1/skills/{id}/versions` is untouched by a deny on `aws-external-anthropic:Create*`. Both happen because operations on an individual skill version are classed as `UpdateSkill`, not as `DeleteSkill` or `CreateSkill`. An administrator who wants no writes at all under `/v1/skills` must deny three actions: `CreateSkill`, `UpdateSkill` and `DeleteSkill`.